**How do I tell whether a Claude Tag thread is actually stuck?**

*The working indicator showed up under my request, and then no reply came. Claude is answering people in other channels. Should our admin reinstall the app?*

Workspace-level fixes such as reinstalling don't apply when Claude responds normally elsewhere. Check the thread for two notices: one beginning `:mute: Claude is muted in this thread`, and one ending `stopped Claude's response in this thread. Mention @Claude to pick up again.` If neither is there, the session behind that thread is stuck, meaning it has neither replied nor posted an error. The problem is confined to that one session. A silent session may still be working through a long task, so be cautious about restarting it.